Three strings cover every data split that a hillclimb test case can belong to: `"train"`, `"val"` and `"test"`. In state schema v2 (claude-api skill), the chosen one goes in the optional `split` field of the `Example`, the record for that case. Free-form details that travel with the case, whatever their shape, have their own optional object named `meta`.

```json
{
  "id": "case_21",
  "prompt": "Convert this table to CSV.",
  "split": "val",
  "meta": { "batch": 3, "language": "en" },
  "results": {}
}
```